**If a proxy in front of the Sentry autofix webhook reformats the JSON, would that explain the 401s I'm seeing?**

It would. Sentry's signature covers the exact bytes it sent, so a proxy that re-serializes the body makes the Sentry autofix quickstart's webhook return 401. The other cause is a `SENTRY_CLIENT_SECRET` copied from a different integration, which you fix by copying the Client Secret again.

A different response is worth telling apart from that:

```json
{"ignored": true}
```

The webhook returns it when the event is not `issue` / `created`, which is expected for other events, or when `SENTRY_PROJECT` does not match the issue's project slug. In that case, check the slug.